**When folder limits and Read only don't hold**

Folder limits and the Read only setting do not restrict what Claude can do to files by way of an app that a Team or Enterprise member has approved. By that route, a file outside the connected folders can be opened, altered or deleted. Anthropic gave this warning in its November 20, 2026 Claude changelog entry for the beta of computer use, the feature that has Claude take screenshots and operate apps.